`voyage-code-4`, the successor to `voyage-code-3`, belongs to the latest generation of text embedding models from Voyage AI by MongoDB. Its optimization targets are code retrieval and agentic coding applications. The context length is 32,000 tokens, and embeddings have 1024 dimensions by default, with 256, 512, or 2048 as alternatives. As a text embedding model, it is called through `embed()`, shown here with the `voyageai` Python package:

```python
import voyageai

vo = voyageai.Client()

texts = ["Sample text 1", "Sample text 2"]

result = vo.embed(texts, model="voyage-code-4", input_type="document")
```